**Q: On Claude Fable 5.1 I edited my system prompt mid-conversation, resent the history with its thinking blocks, and got a 400. A friend's account does the same thing without errors. What gives?**

On Claude Fable 5.1, the API checks that nothing before a replayed thinking block has changed. A change to `system`, to `tools`, or to an earlier message fails that check. The 400 error applies to accounts that are new on or after August 31, 2026, so account age may explain why your friend sees something different.

On Claude Models on Google Cloud (Google managed) and on Amazon Bedrock, whether an account counts as new goes by its first use of any Claude model there. To avoid the error, leave everything before the block as it was.